Before a release, Dele writes an automated test that relabels a stored secret and tags it as production. He wants to know which values in the reply his test can check.

The call is Update a Credential in the Claude API, a beta endpoint (`anthropic-beta: managed-agents-2026-04-01`) that edits a credential kept in a vault. Suppose he posts this body to `/v1/vaults/{vault_id}/credentials/{credential_id}`:

```json
{"display_name": "Example credential", "metadata": {"environment": "production"}}
```

A sample reply to that request echoes both values: `display_name` is `"Example credential"` and `metadata` is `{"environment": "production"}`. Its `created_at` and `updated_at` fields are timestamps such as `"2026-03-15T10:00:00Z"`, and `archived_at` is `null`.

Dele should test for the `environment` key specifically, because `metadata` works as a patch: a string upserts a key, `null` deletes it, and omitted keys are preserved.